**Task breakdown: linking an Azure subscription to an Anthropic organization**

This breakdown turns the Azure link in Anthropic's Verification Portal into assignable tasks.

**Task 0: confirm that self-serve linking applies.** If your own customers use Claude through your product on Claude in Microsoft Foundry, close the remaining tasks. In that case you don't link the subscription, and your Anthropic account team links your Foundry organization. (The other exception to self-serve linking concerns Enterprise Frontier Safeguards or zero data retention on Amazon Bedrock, where the link starts from AWS.)

**Task 1: check the subscription.** A Claude model must already be deployed in Microsoft Foundry in it. If your company has both internal use and customer use, they need separate accounts.

**Task 2: name the cloud admins.** Azure calls for a directory admin and a subscription owner.

**Task 3: collect two identifiers.** The **Link account** form at https://portal.anthropic.com/linked-accounts asks for the subscription ID and the directory (tenant) ID.

**Task 4: first command.** Assign it to someone with a Microsoft Entra role such as Cloud Application Administrator. Include the directory (tenant) ID with the commands.

**Task 5: second command.** Assign it to a subscription owner.

**Task 6: confirm in the portal.** When the setup has finished, the person linking clicks **I've granted access**. The portal starts saving the attempt at that click, and the saved attempt exists only in that browser. Give this task and the verification that follows to someone who will stay in the same browser.